Claude Code looks for changes to an organization's server-managed settings when it starts and once an hour while a session runs, and it stores a local copy of them. If the organization hasn't configured any, the copy is just `{}`. The copy exists only when a session fetches these settings, logging out deletes it, and the age-based retention sweep leaves it alone. That cache is `remote-settings.json` in `~/.claude/`.